**I'm new to the Claude Agent SDK. It finds Claude Code but says it can't launch it. Where do I begin?**

Begin with the path. In both the Python and TypeScript Claude Agent SDKs, this failure usually happens because the resolved CLI path leads to something that isn't runnable. Typical examples are a text file, a directory, or a file that lacks execute permission.

Work through these checks:

1. Look at the path you configured (`cli_path` in Python, `pathToClaudeCodeExecutable` in TypeScript) and confirm it names the `claude` executable itself, not something else such as a folder.
2. Confirm that file has execute permission.
3. In TypeScript only, verify that the directory you set in the `cwd` option exists, since a missing one also produces the "exists but failed to launch" messages.